Tomás is writing the test scenario for an accepted Model Context Protocol (MCP) proposal whose behavior belongs to a specification release that hasn't shipped. No dated version exists yet, and he is tempted to label the scenario with a guessed date or with the last released version.

Neither is right under SEP-2484, the MCP Process proposal created on 2026-03-27 that requires conformance scenarios for Standards Track SEPs with observable protocol behavior. A new conformance scenario targets the conformance repository's draft spec-version tag for the upcoming release. Tomás tags the scenario with his SEP number, points it at that draft tag and gets it merged.

The draft tag is temporary. When that spec version is released, the scenario's spec-version tag is updated from the draft tag to the dated version, and this happens as part of the normal release process.